A cost dashboard at a photo-printing shop groups Azure resources by an `owner=orders` label. The developer of the shop's order-status assistant wants to prepare a labeled key for Claude without dropping it from that dashboard.

An existing Azure Key Vault key is readied for Claude's customer-managed encryption keys (CMEK) with `az keyvault key set-attributes`, run in the Azure CLI or Cloud Shell. The command replaces the tags on the key's current version, so any tag that should survive has to be listed again in `--tags` as `name=value`:

```bash
az keyvault key set-attributes \
  --vault-name <your-vault-name> \
  --name <your-key-name> \
  --ops wrapKey unwrapKey \
  --tags anthropic-org-<ORGANIZATION_UUID>=true owner=orders
```

`<ORGANIZATION_UUID>` is the Anthropic organization ID in lowercase. The command also limits the key to the `wrapKey` and `unwrapKey` operations. The key must be a supported type, and the service principal and role assignment steps still apply.